**Q: Do I have to create a second OAuth client so developers can use Google sign-in with Vertex AI in Claude Code?**

No. Claude Code uses the OAuth client that you created for Claude Desktop, so there's nothing more to register. This covers in-app Google sign-in, which appears on the Enterprise Admin Console's **Connection** page as **Vertex AI** with **Interactive sign-in**.

The remaining requirements:

- **Version:** Claude Code 2.1.340 or later. On earlier versions, each developer needs their own Google Cloud credentials.
- **Account:** each developer signs in with a Google account that has access to your project.
- **Network:** the terminal must reach `oauth2.googleapis.com`, and the browser must reach `accounts.google.com`.